**`permissions.deny` in auto mode**

`permissions.deny` is the Claude Code permission setting for actions that must never run. In auto mode, where a classifier reviews tool calls instead of prompting you, a deny rule blocks a matching action before the classifier is consulted at all. The block is firm: the classifier can't override it, and user intent can't override it either.